**Q: Before I add third-party plugins I like to know what's inside them and what they talk to. What does Website Redesign & Landing Page Design bundle, and does it connect to any outside service?**

Two components appear under "What's included" on the plugin's Claude marketplace listing. The first is Pagespool for Website Screenshots, and it is the one with a stated outside connection: it connects to `api.pagespool.com`. The second is `website-redesign`, described as website redesign and landing page design, covering a new version of a homepage or online shop, a business landing page, or a website like one the user links. The Pagespool address is the only connection that the list of included components names.